# Worked Example: Choosing Periods for an S&P Global IB/M&A Tear Sheet

Suppose a banker requests an Investment Banking / M&A profile of a hypothetical company through the tear-sheet skill in S&P Global's plugin (GitHub repository anthropics/financial-services). Assume its latest completed fiscal year is FY2024 and that results are available through Q3 2025.

**Annual financials.** The skill tells Claude to pull four fiscal years and display three. Here that means retrieving FY2021 to FY2024 and showing FY2022, FY2023 and FY2024. FY2021 is used only to compute year-over-year (YoY) growth for FY2022.

**The LTM column.** Last-twelve-months (LTM) data is available in this case, so a column is added to the right of FY2024. The label pattern is "LTM [quarter end date]", which gives "LTM Q3 2025". The skill's reason is that bankers use LTM for valuation cross-checks, and a view limited to fiscal years can be 6+ months stale.

| Metric ($M) | FY2022 | FY2023 | FY2024 | LTM Q3 2025 |
|---|---|---|---|---|
| Revenue | | | | |
| Revenue Growth % | | | | |

The remaining rows are gross profit, gross margin %, EBITDA, EBITDA margin %, operating income, net income, capex, free cash flow (FCF) and FCF margin %. According to the skill, margins and FCF conversion count as much as absolute scale in M&A, because a buyer is judging efficiency and cash generation potential.

**Segments.** Segment revenue needs two fiscal years, FY2023 and FY2024, to yield one YoY growth figure. The table shows each segment with revenue ($M), % of total and YoY growth. Had no segment data been available, Claude would write 2-3 sentences on the revenue mix instead, because an empty table looks broken.